An event-ticketing site has an agent on Claude Managed Agents (beta) that compiles venue details, and lately its summaries come back with gaps. The developer's first instinct is to rewrite the instructions.

Two checks are worth making before that. A session reports errors through `session.error` events, so the session's events are the place to look for reported problems. Tool results deserve a review too, since a failing tool is often the reason an agent acts unexpectedly.

The session viewer in the Claude Console, open to Developers and Admins, helps with both. Its Inspector side panel has an **Events** tab listing every raw event on the current thread. The **Tools** tab shows each tool's failures, along with call counts and median duration. Selecting a tool lists its calls, and the developer can jump from there to one in the transcript.